A freelance illustrator did several jobs for Mei's online stationery shop, and Mei paid him through PayPal every time. Other helpers were paid out through Stripe. She wonders whether these people might already be getting a tax form from the payment company.

They might. The tax-season-organizer skill in Anthropic's small-business plugin notes that PayPal issues its own 1099-K to contractors above the threshold, and it attaches the same caveat to Stripe. During year-end 1099 prep, the skill has Claude pull all "Goods & Services" payments sent through PayPal and all transfers or payouts made to external parties through Stripe.

These payments are flagged separately in the output. The decision belongs to Mei's accountant, who determines whether a 1099-NEC is also needed for a contractor who may already be covered by a 1099-K.